The finance team has handed an IT administrator five figures: the labor rate, the overhead rate, the margin rules, the hourly cost of downtime and the basis for costing scrap. He is asked to make them available to the plant's Claude session without putting them in a repository file, and he needs the exact names to use.

The Claude for Manufacturing plugin reads each of these commercial values from its own environment variable:

- Labor rate: `MFG_LABOR_RATE`
- Burden / overhead rate: `MFG_BURDEN_RATE`
- Margin rules: `MFG_MARGIN_RULES`
- Downtime cost per hour: `MFG_DOWNTIME_COST_PER_HOUR`
- Scrap costing basis: `MFG_SCRAP_COSTING_BASIS`

He sets them in the environment that the Claude session runs in. The plugin's `onboarding` skill then confirms by name that a value is readable, for example `"burden rate is set"`, and never by value.